"AI creative partner" is the phrase that fal's listing in the Claude Marketplace uses for its creative agent. Three things define that agent: Claude powers it, the fal generative media platform is its foundation, and fal's API is how it reaches what the listing calls leading generative media models. The product's name is fal Agent.